Which rules govern a piece of client-facing content depends on who sends it, and four sender types are possible: broker-dealer only, dual registrant (both registered investment adviser and broker-dealer), state-registered adviser, and SEC-registered RIA. Language red flags, listed in section 5, are screened whatever the type. The advertisement test together with sections 2–4 (general prohibitions; performance advertising; testimonials, endorsements and ratings) forms the Marketing Rule's checks. This sorting is called scope determination, and the Claude for Financial Advisors SEC compliance checklist, which reflects the rules as of July 2026, places it first.